**Sanity check before I run this in Python: for a $750 monthly cap on a Claude Enterprise member, is `amount=750` right?**

Two things are off: the type and the unit. The Spend Limits API takes `amount` as a string in minor units of your billing currency, which means cents for USD. A $750.00 cap is `"75000"`, whereas `"750"` would give the member $7.50. The Python SDK call that sets the per-user override looks like this:

```python
import anthropic

client = anthropic.Anthropic()

spend_limit = client.beta.organization.spend_limits.set(
    scope={"type": "user", "user_id": "user_01AbCdEfGh"}, amount="75000"
)
print(spend_limit.id, spend_limit.amount)
```

Replace `user_id` with your member's ID. You need an Enterprise Admin API key with the `write:spend_limits` scope, and the API works only for Claude Enterprise organizations.